**Q: Sent SIGTERM twice to a Claude Code self-hosted runner. It quit without finishing cleanup. Why?**

The second signal most likely arrived during the drain, the runner's graceful shutdown that waits for turns, terminates session processes and runs the `post-session` hook. A `SIGTERM` received while the runner is already draining force-exits it immediately and skips whatever remains of that sequence.

Without `--defer-shutdown-max-min`, the first `SIGTERM` starts the drain, so the second one is the force-exit. With that flag set (Claude Code v2.1.238 or later), a second signal sent during the deferral minutes or the post-release grace starts the drain instead, and the signal after that force-exits. For a clean shutdown, send nothing further once draining has begun. Self-hosted environments are in public beta on Team and Enterprise plans.